Suppose a self-hosted Claude Managed Agents (beta) deployment hands every work item to a script, and the team wants a different idle wait or concurrent tool calls. Setting those on the poller changes nothing:

```bash
# Both limits are ignored here
ant beta:worker poll --on-work ./launch.sh --max-idle 0 --max-concurrent-calls 3
```

The `ant` CLI poller disregards the two flags once `--on-work` is present. The fix is to move `--max-idle` and `--max-concurrent-calls` onto the `ant beta:worker run` command that `launch.sh` starts.